June 2026 is the month to keep in mind when judging how recent the knowledge of Claude Opus 5.5 is. It serves as the model's training data cutoff. It also marks the point through which what Claude Opus 5.5 knows is at its most extensive and reliable, a date that Anthropic calls the reliable knowledge cutoff.